Maya runs renewals for a gym chain and wants a script that sets up a new round of outbound calls each month, checks what already exists, and cleans up old rounds. In the Zoom Contact Center API, as listed in the Zoom plugin's rest-api reference, each round is an outbound campaign, and five operations cover that lifecycle:

```
GET    /contact_center/outbound_campaign/campaigns               listOutboundCampaigns
POST   /contact_center/outbound_campaign/campaigns               createOutboundCampaign
GET    /contact_center/outbound_campaign/campaigns/{campaignId}  getOutboundCampaign
PATCH  /contact_center/outbound_campaign/campaigns/{campaignId}  updateOutboundCampaign
DELETE /contact_center/outbound_campaign/campaigns/{campaignId}  deleteOutboundCampaign
```

Listing and creating share the collection path and differ only by method. Reading, changing or deleting one campaign adds its `{campaignId}` to the path. Her script would list first, POST a new campaign, and later DELETE finished ones by ID.